The `Invoice` and `LineItem` Pydantic classes below form an invoice extraction schema for structured outputs, the Claude Platform feature that makes a response follow a JSON schema.

```python
from pydantic import BaseModel


class LineItem(BaseModel):
    description: str
    quantity: float
    unit_price: float


class Invoice(BaseModel):
    invoice_number: str
    date: str
    total_amount: float
    line_items: list[LineItem]
    customer_name: str
```

Four fields are typed `str`: `invoice_number`, `date`, `customer_name` and the `description` of each line item. Three are typed `float`: `total_amount`, `quantity` and `unit_price`. The matching Anthropic Python SDK request, made with `client.messages.parse()`, sets `model="claude-opus-5-6"` and `max_tokens=4096`.